**My sales emails always end up sounding like marketing material. Does Anthropic's small-business plugin do anything to catch that?**

It does. The plugin's outreach-composer skill has a reference file called the Slop Test, which screens drafts for machine-written patterns, and its first fast check asks whether the business owner would say a given sentence out loud. Claude is told to read the sentence aloud in the owner's voice and to rewrite it if it sounds like a brochure. The file treats this as the most frequent giveaway, describing business email that nobody would ever say as "the most common tell there is."